**Questions and answers on starting with Anthropic's find-and-fix loop**

These answers draw on Anthropic's guide "Using LLMs to secure source code," published May 27, 2026, about working with Claude Opus to discover, verify, triage and patch vulnerabilities.

*Why does Anthropic urge defenders to do this?*
Anthropic wrote, "We believe it's getting easier for models to find and exploit vulnerabilities in code." It follows, in Anthropic's view, that defenders must find and fix their vulnerabilities before adversaries exploit them. The company called the work critical and high stakes, and also said that, done right, it is the start of a more hopeful shift toward fixing flaws ahead of attackers.

*What is the way to try it?*
Clone `defending-code-reference-harness` and run `/quickstart` in Claude Code. On a demo target, it walks interactively from threat modeling through scanning to triage. An autonomous harness is also in the repository, along with a `/customize` skill that updates the harness for the user's environment.

*Should spending go to more scans first?*
No. A first scan will turn up more findings than expected, and most will require verification and triage. The pipeline that follows the scan should be budgeted before additional scanning is.

*Can the model's patches ship without a person responsible?*
The guide says a human still needs to own each patch, even though the model can write it. Generated patches can fail predictably by fixing the symptom rather than the root cause, blocking legitimate input, or removing access to a dependent service. Validating each patch as much as possible is intended to cut review effort and leave the dev team free for nuances the model might miss, such as incoming changes or code style.